**Upgrading from Claude Pro for the API credits: four expectations to check first**

A developer on Claude Pro might move to Max or Ultra after hearing that those plans include monthly credits for the Claude API. Here is how common expectations compare with the rules.

**"Pro must include a smaller credit already."** It includes none. Free, Pro, and Enterprise plans aren't eligible. Max provides $100 USD a month, Ultra provides $200 USD, and Team provides a pooled balance of up to $500 USD.

**"I can use the credits this weekend if I subscribe on Friday."** New subscribers can claim only after 7 days on an eligible plan, and the plan has to be active and in good standing. Subscribers who aren't eligible don't see API credits in their settings page at all. If you think you qualify and the option isn't there, contact support.

**"My application reaches Claude through a cloud platform, and the credits will lower that bill."** They won't. The credits apply only to the Claude API on Claude Platform and are unavailable on every cloud platform. Using the Claude Console with that cloud platform makes no difference.

**"The credits will stretch my Claude Code limits."** The credits leave usage limits in Claude and in Claude Code exactly as they are. They exist for building and running your own applications and agents.

The credits suit a developer who calls the Claude API on Claude Platform and can wait out the first 7 days. For cloud-platform traffic or higher Claude Code limits, they provide nothing.